**Q: I'm new to the Anthropic Java SDK. Is there a method that tells me what kind of error I got? And is there structured information about why a response stopped?**

Both exist. Version 2.19.0 (2026-03-31) added an `errorType()` method to `AnthropicServiceException`. Version 2.20.0 (2026-04-01) added structured `stop_details` to message responses.

Beta messages changed later. In version 3.27.0 (2026-12-22), `stopDetails()` on a beta message began returning the `BetaStopDetails` union, so you check its type before reading a refusal's fields. This reads a refusal's category:

```java
message.stopDetails().flatMap(BetaStopDetails::refusal).flatMap(BetaRefusalStopDetails::category)
```

A library that was built against an earlier version and reads `stopDetails()` on a beta message must be rebuilt, or it can throw `ClassCastException`.